An agent that starts from zero in every session cannot use anything it worked out earlier. Anthropic addressed this for agents built on Claude Managed Agents with a feature that lets what is learned in one session be kept and then used in the session that follows. That feature is called memory, and Anthropic's claude.com changelog announced it as a public beta on April 23, 2026.